Vault archival in Claude Managed Agents (beta), performed with `POST /v1/vaults/{id}/archive`, does not stop work that is in progress. A session that is already running with the vault keeps running. The restriction falls on later sessions: any future session that references the archived vault fails. Sessions reference a vault, which is an end user's collection of credentials, through the `vault_ids` parameter at creation, so code that creates sessions should stop passing that vault's ID once it is archived.